About 30 minutes a week dropped to five: that is the change Anthropic's Austin Lau reported in June 2026 for his Google Search Console reporting. The time he still puts in is reserved for judgement work, namely supplying context the report lacks and workshopping its callouts. The rest happens without him because the task is set to repeat weekly through the scheduling feature of Claude Cowork.